`POST /v1/organizations/spend_limits` sets a per-user limit for a Claude Enterprise member, but it does not transition that member's pending increase request. To resolve the request with approval, the Spend Limits API provides a dedicated call:

```text
POST /v1/organizations/spend_limit_increase_requests/{id}/approve
```

The per-user spend limit row that results is the same either way; what differs is whether the request itself moves on. Being `POST` endpoints, both need an Enterprise Admin API key with the `write:spend_limits` scope.